Two actor types, `BetaConnectorUserActor` and `BetaConnectorAPIActor`, are grouped as alternatives in the Claude platform's beta Connector Requests API, which organizations use to manage requests from members for directory connectors. Code that handles the combined type should expect either one of them. The union that joins these two is called `BetaConnectorRequestResolvedBy`.